On Claude Platform, parallel tool calling means that Claude issues several tool calls together when none of them depends on another's result. Claude's latest models do this with a high success rate even when the prompt never asks for it. During research they run multiple speculative searches. While building context they read several files at once, which gets them there faster. They also run bash commands in parallel, and that case carries a warning: the simultaneous commands can bottleneck system performance.